**What a 200 from the Claude Enterprise token usage report contains**

Time buckets, a freshness timestamp, two pagination values and an organization ID make up the whole top level of a successful response from the Claude API's legacy Claude Enterprise token usage report. The buckets arrive as an array in `data`. The refresh time is `data_refreshed_at`, paging relies on `has_more` and `next_page`, and the organization is identified by `organization_id`. These five fields form the JSON object returned by `GET /v1/organizations/analytics/usage_report`, which requires the `read:analytics` scope and which new integrations should pass over in favor of `GET /v1/organizations/analytics/usage`.